**Before a pipeline removes a Plugin it doesn't recognize**

A Plugin that your pipeline never created may still have been added in claude.ai by a member or an administrator, so Anthropic's documentation says that this alone is no reason to delete it. Deletion is permanent and takes all of the Plugin's versions with it, matching an administrator's deletion in claude.ai. It reaches organization-owned and member-owned Plugins alike, even those of former members. The Claude API call is `DELETE /v1/organizations/plugins/{plugin_id}`, named Delete Plugin.